"Vertex AI improves every day in terms of tokens per second," said Samuel Stankiewicz, speaking about the Google Cloud service on which his company runs Claude. Anthropic's customer story uses the remark to show that infrastructure performance affected the decision to adopt Claude on Vertex AI. Stankiewicz is CTO of Spring.new, a platform where business teams build custom applications through natural language prompts.